**Coverage and Upjohn queries in the internal-investigation skill**

The internal-investigation skill in Anthropic's claude-for-legal employment-legal plugin answers a coverage query ("what do we still need" or "what are our gaps") by reading `sources-checklist.yaml` and the `evidentiary_gaps` in `log.yaml`. It reports checklist items still open, gaps logged, and any accounts that reference sources not yet gathered. An Upjohn query ("have we documented Upjohn warnings") checks the Upjohn checklist item and any log entries tagged as Upjohn documentation, and raises a flag if this is not yet completed.